Running a Claude Managed Agents deployment manually is no way to test a run-level webhook handler, because only runs launched by the schedule emit the `deployment_run.*` types. A scheduled run announces itself with `deployment_run.started` and reports its result with `deployment_run.succeeded` or `deployment_run.failed`. To match those events to each other, compare `data.deployment_run_id`, which is identical across one run's events. Arrival order is not guaranteed, so the ID is the dependable link.